**Q: Can I point a Messages API request straight at a local directory of Agent Skill files, or is there a step before that? Python.**

An upload comes first. Create the custom Skill (your folder with `SKILL.md`), then use the ID from the create response, which looks like `skill_01AbCdEfGhIjKlMnOpQrStUv`, as the `skill_id` of a `"type": "custom"` entry in `container["skills"]`. The request also needs the code execution tool.

```python
import anthropic
from anthropic.lib import files_from_dir

client = anthropic.Anthropic()

dcf_skill = client.skills.create(
    files=files_from_dir("/path/to/dcf_skill"),
)

response = client.messages.create(
    model="claude-opus-5-6",
    max_tokens=4096,
    container={
        "skills": [
            {"type": "custom", "skill_id": dcf_skill.id, "version": "latest"},
        ]
    },
    messages=[{"role": "user", "content": "Run a DCF valuation for a SaaS company"}],
    tools=[{"type": "code_execution_20250825", "name": "code_execution"}],
)
```

The request carries the ID, and the local path appears only in the upload call.